`/corporate-legal:matter-workspace` is the command that manages per-client matter workspaces in the corporate-legal plugin of Anthropic's claude-for-legal repository. Its argument hint is:

```
<new | list | switch | close | none> [slug]
```

The skill dispatches on the first token of `$ARGUMENTS`. A slug is the short name of a matter. `new <slug>` creates a matter, `list` shows matters with their status and an active flag, `switch <slug>` sets the active matter, `close <slug>` archives a matter, and `none` detaches from any active matter so that work happens at practice level only.